**How to clear three setup problems before mapping a query with scArches**

scArches (single-cell architecture surgery) maps new single-cell data, called the query, onto a pre-trained reference model without retraining from scratch. The scvi-tools skill in Anthropic's bio-research plugin includes a scArches reference file, and three entries in its troubleshooting table concern setup: software version, gene names and memory.

**1. Check the library version.** A version mismatch, according to the scArches guide, comes from running a different scvi-tools version. Its remedy is to use the same version that was used to train the reference model. The installed version can be printed first:

```python
import scvi

print(f"scvi-tools version: {scvi.__version__}")
```

**2. Compare gene names.** With the reference loaded as `reference_model` and the query as `adata_query`, count the genes that the two share:

```python
reference_genes = reference_model.adata.var_names
query_genes = adata_query.var_names

common_genes = reference_genes.intersection(query_genes)
print(f"Reference genes: {len(reference_genes)}")
print(f"Query genes: {len(query_genes)}")
print(f"Overlap: {len(common_genes)}")
```

When the genes of the query and the reference model fail to match, the cause listed in the table is different gene naming. The fix is to convert gene IDs between the two schemes, Ensembl IDs and gene symbols, in whichever direction the data requires.

**3. Watch the size of the query.** If mapping stops with a memory error, the guide points to a large query as the reason and advises processing the query in batches.

Each of the three remedies targets a different object. The version fix changes the software environment, the gene fix changes the identifiers, and the memory fix changes how much of the query is handled at one time.